Anthropic's check of `review-responses/` runs on a schedule. In Enterprise Frontier Safeguards (beta), this prefix of the Case bucket holds the response files that reviewers write to report what they found in a Safety Case, which is Anthropic's request to investigate a set of messages. Because the check is scheduled, give it a day after writing a file before you expect the Safety Case to close. That path applies to Amazon S3. In a Google Cloud Storage bucket set up with the Claude Console's Terraform file, a folder named after your Anthropic organization ID comes first.